The "Settings" group in the Electron Meeting SDK module map of the partner-built Zoom plugin for Claude (GitHub repository anthropics/knowledge-work-plugins) contains five modules. One is `zoom_setting` itself, and the other four are `zoom_setting_audio`, `zoom_setting_video`, `zoom_setting_share` and `zoom_setting_recording`. Their reference files appear in the map as follows:

```
module-zoom_setting.md
module-zoom_setting_audio.md
module-zoom_setting_video.md
module-zoom_setting_share.md
module-zoom_setting_recording.md
```